"Cost Optimization on the Claude API," a Claude Cookbook notebook dated August 9, 2026, compares versions of an insurance-claims agent that differ by model, effort level and prompt caching. Every cached configuration gets two trials. For each trial the results list passes out of 10, request count, cost per task, cost per 10,000 tasks, and the IDs of missed eval cases. Identical settings did not always give identical scores: cached Haiku passed 7/10 in its first trial and 4/10 in its second.